Debug output that dumps every content block of a Claude API response becomes risky once compaction (beta `compact-2026-01-12`) is enabled, because the summary that compaction returns may include secrets. A Go developer who only wants to know that a response carried such a summary can test for its presence and throw the value away:

```go
if _, ok := block.AsAny().(anthropic.BetaCompactionBlock); ok {
    fmt.Println("compaction block")
}
```

Here `block` is one element of `resp.Content`. The type being matched, and never displayed or logged, is the Anthropic Go SDK's `anthropic.BetaCompactionBlock`.